**Scopes in the Zoom plugin's Chatbot API reference**

The Chatbot API reference (`chatbot.md`) in the partner-built Zoom plugin for Claude, held in Anthropic's `knowledge-work-plugins` repository, includes a caution about scopes, the named permissions tied to API calls. It says that scope names are defined per operation and that they frequently use granular scope names. Its instruction is: "Check the API Hub operation page for the exact scopes before implementation." The file's own endpoint table gives methods, paths, summaries and operation IDs, with no scope column.